**Are the PHP argument names for Bedrock the same as Python's `aws_access_key` and friends?** *I'm translating a teammate's snippet.*

They differ. In the Anthropic PHP SDK, the Amazon Bedrock client is `Anthropic\Bedrock\Client`, and its `withCredentials` method names the values `accessKeyId`, `secretAccessKey`, `securityToken` (the AWS session token) and `region`:

```php
<?php

use Anthropic\Bedrock;

$client = Bedrock\Client::withCredentials(
    accessKeyId: getenv('AWS_ACCESS_KEY_ID'),
    secretAccessKey: getenv('AWS_SECRET_ACCESS_KEY'),
    region: 'us-west-2',
    securityToken: getenv('AWS_SESSION_TOKEN'),
);

$message = $client->messages->create(
    maxTokens: 256,
    messages: [
        ['role' => 'user', 'content' => 'Hello, world']
    ],
    model: 'global.anthropic.claude-opus-4-6-v1',
);
echo $message->content[0]->text;
```

The token limit is camel-cased as `maxTokens`. Because Claude Opus 4.6 doesn't support API version `2026-10-21` on Bedrock, stay on the last major SDK version before it and pin that version, or requests can return a 400 error.